**Why a Linux SSH host stops starting Claude Code engines**

When Claude Desktop's remote servers on a Linux SSH host refuse to launch new engines, one cause is a faulty time-limit file: a bad value, wrong ownership or mode, or storage on a network share. Meanwhile, a server that previously read a limit goes on enforcing it, and one that never did applies just the 30-day cutoff. New engines remain blocked until root repairs `/etc/claude-desktop-ssh/settings.json`.